An independent developer's Zoom app has stopped reacting to events. She wants a script that pulls the app's delivery logs and saves a copy of its definition, without any ability to change the app.

The classic OAuth scope `marketplace_app:read` fits this job. A scope is a named permission tied to a list of APIs. The Zoom plugin for Claude, in anthropics/knowledge-work-plugins, describes this one as "View your marketplace app information" and lists five APIs:

- Get information about an app
- Get a user's app requests
- Validate an app manifest
- Export an app manifest from an existing app
- Get webhook logs

Her script uses Get webhook logs for the logs and the export API to save the manifest, the app's definition. The same scope lets it validate a manifest. Creating, deleting and updating apps belong to `marketplace_app:write` instead.